`workflow_run.status_running` is the Claude Managed Agents (beta) event saying that a dynamic workflow run is running, and it identifies the run by `workflow_run_id`. The server sends it when the run begins to execute, and that moment can come a while after `workflow_run.created`, the event that announces the run. It is not guaranteed to be the first status event: a run that is idle (paused) from the start might receive `workflow_run.status_idle` before it.